Amara owns a small online plant nursery. She set rules in her robots.txt file, yet something in her traffic logs makes her think one of Anthropic's web robots isn't behaving as it should. She drafts a report from the personal webmail account she uses for everything.

Emailing Anthropic is the right move: site owners can write in with further questions about its bots (ClaudeBot, Claude-User and Claude-SearchBot) or when they believe a bot may be malfunctioning. The sending address matters, however. Anthropic asks people to reach out from an email address that includes the domain they are writing about, because reports are otherwise difficult to verify. Amara should therefore send the message from her mailbox on the nursery's own domain. Broader information on Anthropic's data handling practices and commitments is in its Help Center.